Fifteen seconds is the shortest default spacing between two memory store syncs while a self-hosted Claude Managed Agents session (beta) runs under `EnvironmentWorker`. No timer drives the syncs: the worker looks at the interval each time a call to a tool running in your sandbox completes. Change the spacing with `memory_sync_interval` in Python, `memorySyncIntervalMs` in TypeScript or `MemorySyncInterval` in Go. Carrying the agent's local file deletions over to the store is a separate choice, made with `memory_sync_deletions`, `memorySyncDeletions` or `MemorySyncDeletions` respectively.